An administrator at a manufacturer on the Claude Enterprise plan knows that engineers used Claude in Excel all week, yet he finds no trace of it in the audit logs. A data export shows nothing either, and he suspects something is broken.

Nothing is broken. Activity in the Claude for Microsoft 365 add-ins (Excel, PowerPoint, Word, and Outlook) is not included in Enterprise audit logs or data exports. The feature that does cover it is the Compliance API, which is separate from audit logs. For Enterprise organizations with the Compliance API enabled, add-in sessions are included in it. The coverage needs no additional setup, and the same Compliance Access Keys apply. If his organization already has the Compliance API enabled, he can look for the Excel sessions there with the existing keys.